Two museums run by one trust each have their own Claude Enterprise organization. A developer at the maritime museum renames a team from "Guides" to "Visitor Staff" through a script, and the science museum's administrator asks why the name changed for them as well.

The explanation is ownership. A Claude Enterprise organization normally belongs to a parent organization, which can hold several linked organizations, like these two museums. Groups belong to the parent, and the linked organizations share them.

The group scopes on an Enterprise Admin API key act on those shared groups. `read:rbac_groups` reads groups and their members, while `write:rbac_groups` creates, renames, and deletes groups and adds or removes group members. The script changed the one "Guides" group that both museums use, so the developer should agree on renames and deletions with the other museum first.